`ant`, the Claude Platform command-line tool, authenticates to Claude Models on Google Cloud (Anthropic managed) with Google Application Default Credentials. These replace both `ant auth login` and a Claude Console API key. The setup has four steps, in order:

1. Set up the Google credentials.
2. Supply the project ID and workspace ID, by flag or by environment variable.
3. Leave unset any competing setting: an API key, an authentication token, a configuration profile, or Anthropic's federation variables.
4. Run `ant auth status` and check that the `Google Cloud` row is marked `(active)`.